**Q: I assumed every friend who clicked my link in the Claude 4 Invite Sweepstakes counted as an entry, with no cap. Is that how it worked?**

No, a click was not enough, and there was a cap. In Anthropic's 2025 Claude 4 Invite Sweepstakes, a referral earned one entry when a unique person did two things: signed up for a first-time Claude.ai account using your unique referral link, and sent at least one message to Claude. A friend who registered but never messaged Claude didn't qualify, and the signup had to be that person's first Claude.ai account. Each user could collect no more than 100 entries over the entry period of May 22 to June 4, 2025.